**Cowork's "Automatically approve" and "Skip all approvals" modes under the HIPAA configuration**

"Automatically approve" and "Skip all approvals" are Cowork permission modes that let Claude act with fewer approvals from the member. In a Claude Enterprise organization with the HIPAA configuration applied, which brings local Claude Code and Cowork under Anthropic's Business Associate Agreement (BAA), "Automatically approve" is covered but stays off until an Owner turns it on in Organization settings > Capabilities. "Skip all approvals" is not available, and no setting enables it.